`remoteFileDownloads` (beta), `autoModeClassifierModel`, `enforceConsoleSignInOrgList` and `deploymentLogo`, listed as new in Claude Desktop v5.11492.0 (2026-11-12), were to go into a device profile only after every device had been updated. Older versions on Linux could refuse a profile holding any key they did not know, and older versions on Windows refused a profile holding only such keys. The settings made in Setup then stopped applying as well. The fifth key, `builtinBrowserClientCertificateHosts`, was the exception: it was to be added first on macOS, and in a Windows policy that set other keys, so that sites kept working through the update.